When a contractor's engagement ends, Wei's offboarding script closes their accounts across a dozen tools. He adds a step for the company's Anthropic organization, guesses at a method called `delete`, and finds that it isn't there.

The Anthropic Python SDK names this operation `remove`. Calling `client.organization.users.remove(user_id)` sends DELETE /v1/organizations/users/{user_id} and returns a `UserRemoveResponse`. The HTTP verb is DELETE even though the Python method has a different name, which explains Wei's wrong guess.

```python
# client is the SDK client
result = client.organization.users.remove(user_id)
```

The `client.organization.users` resource has four methods: `retrieve`, `update`, `list` and `remove`. It has no `delete` method and no `create` method, so a matching onboarding script cannot call `create` on this resource either.